# Running a live demo from the self-hosted Claude Managed Agents console

This checklist is for someone who will show an agent at work in the browser console of a self-hosted Claude Managed Agents server.

## Before the audience arrives

Confirm that the environment you plan to use has a worker. A worker polls an environment and runs a blank agent's built-in tools, such as `bash`. If none is polling, the demo stalls, because the first tool call waits until a worker runs it. Environments are created by administrators, who can also check an environment's **Workers** tab, so ask one of them if you don't hold that role.

## During the demo

1. In the sidebar, select **Agents**, and then click **Create agent**. Pick **Blank agent** or another starting point, name the agent, and click **Create agent**.
2. From the agent's page, click **Start session**. Select the environment that you checked, and click **Create session**.
3. Send a message from the box at the bottom of the session's page. The audience can watch the page update as the agent works.

## Reading a pause on screen

An **Idle** badge doesn't always mean that the agent has nothing left to do. The session carries that badge while a tool call is waiting for you. Look for a tool call card with **Approve** and **Deny** on it, and click one.

## Showing other work

To display a different session, including one that an application started through the API, select **Sessions** in the sidebar and then select the session. Your role limits the list, so check beforehand that the session is visible under your sign-in.